**Counting on client-side filtering for tool activity?**

*To see which tools my agent called, I pull a session's whole history in Python and discard everything else with an `if`. I figured the list call had no filter. True?*

It has one. In Claude Managed Agents (beta), `client.beta.sessions.events.list` takes a `types` argument that returns only the event types you name. For tool calls and their results, pass `agent.tool_use` and `agent.tool_result`:

```python
events = client.beta.sessions.events.list(
    session.id,
    types=["agent.tool_use", "agent.tool_result"],
)
for event in events.data:
    print(f"[{event.type}] {event.processed_at}")
```

Your `if` check becomes unnecessary, because `events.data` holds just those two types. Note that `agent.mcp_tool_use` and `agent.custom_tool_use` are separate event types, which this filter doesn't name. Omit `types` when you want the full history.